`CLAUDE_CODE_PLUGIN_SEED_DIR` points Claude Code at a plugin seed, a plugins directory that was filled in at build time. At startup, Claude Code registers the marketplaces (plugin catalogs) found in the seed, and it loads plugin caches from the seed where they sit, with no cloning. Seeds are meant for container images and CI runners that can't clone at runtime, and they also serve users without a git-host account.